**Our onboarding automation hands out tools when a team forms, and we pull them back when a project ends. We're also a Terraform shop. What fits for Claude Tag in Slack?**

Claude Tag Bundles cover both halves of that cycle. A Bundle is a named set of access (connectors, repositories, plugins, credentials, domains) that you attach to a Slack channel or workspace. Bundles are meant for granting teams their tools from a pipeline, and for taking back access that you gave a channel or workspace earlier. Keep in mind that detaching removes one attachment, and Claude retains the access through any other, such as one on the channel's workspace.

Since you already use Terraform, you can manage Claude Tag with Terraform. The Claude Tag API is a beta for Claude Enterprise organizations only.